**Same code, different totals on two machines**

Ravi, a DevOps engineer, runs an incident-notes agent that continues one conversation across several calls. On his laptop each reported cost includes earlier calls, but on an older build server each figure covers only the current call.

The Claude Code version accounts for this difference. Before Claude Code v2.1.277, a session resumed through the Claude Agent SDK or `claude -p` started its cost totals at zero, so each call's results covered only that call and left out the session's earlier spend. From v2.1.277, Claude Code saves the totals to the session's transcript when the process exits normally and restores them when a later call resumes or forks the session.

The accounting follows the version. On the older server, a session total means adding each call's last `total_cost_usd`. On v2.1.277 or later, Ravi reads the latest result only, since summing double-counts restored spend. Both figures are client-side estimates.